**Worked example: will an alert burst exceed the Claude Code routine fire limits?**

A team triggers Claude Code routines, saved configurations of a prompt, repositories, and connectors, through the experimental endpoint `POST https://api.anthropic.com/v1/claude_code/routines/{routine_id}/fire`. Two hourly limits apply, and as the API is experimental they might change:

- Per routine: 30 fires per hour, shared among API fires, the **Run now** button in the web UI, and one-shot re-arms.
- Per account: 100 API fires per hour across all routines.

**Case 1, one routine.** Within one hourly window an engineer presses **Run now** 4 times while testing, and the alerting system sends 28 API fires. The total is 32 against an allowance of 30, so the routine limit is exceeded by two even though the API fires alone stay under it.

**Case 2, four routines.** Each receives 27 API fires in the hour. Every routine is below 30, but 4 × 27 = 108, which is eight past the account limit of 100.

**Case 3, a retrying webhook.** Twelve alerts arrive, and the webhook sender delivers each one twice. The endpoint offers no idempotency key and creates a new session for each successful request, so the result is 24 sessions and 24 of the routine's 30 fires.

When either limit is reached, the endpoint answers `429 rate_limit_error`, and its `Retry-After` header indicates when the window resets.

Fire counts are not the only resource. Sessions started this way draw down the same Claude Code subscription usage as interactive sessions, so the twelve duplicates in Case 3 consume usage that interactive work also relies on.